**`onUserVideoStatusChanged`**

`onUserVideoStatusChanged` is the `IZoomVideoSDKDelegate` callback in the Zoom Video SDK for Windows where video should be subscribed to. The Zoom plugin's delegate template marks this as important: subscription belongs here and not in `onUserJoin`. When a video subscription fails, the SDK calls `onVideoCanvasSubscribeFail` with a reason, the user and a handle.

```cpp
void onUserVideoStatusChanged(IZoomVideoSDKVideoHelper* helper,
                              IVideoSDKVector<IZoomVideoSDKUser*>* userList) override {
    // IMPORTANT: Subscribe to video here, not in onUserJoin
}

void onVideoCanvasSubscribeFail(ZoomVideoSDKSubscribeFailReason reason,
                                IZoomVideoSDKUser* user, void* handle) override {
}
```